**Q: Here's a weird one. I launch our Claude Code self-hosted runner from my shell and it's fine, but the moment our supervisor launches it, it fails. The command is identical. What's different?**

The command may match, but the environment around it may not. Compare four things between your shell and the supervised service: the user, the home directory, the `PATH`, and the memory limit.

Git setup is sensitive to these. Both the `--configure-git` flag and the Anthropic git proxy (`--use-anthropic-git-proxy`) need git on the `PATH` and a writable `~/.gitconfig`. If the service runs as a user whose `PATH` lacks git, or whose `~/.gitconfig` isn't writable, those requirements aren't met. Read the last `[runner:fatal]` or `error:` line too, because it states why the runner stopped. Self-hosted environments are in public beta on Team and Enterprise plans.